A used-car auction site logs into two hosts after a busy sale. On the first, `/mnt/memory/` holds nothing from the pricing agent's finished sessions. On the second, where a supervisor killed the worker mid-session, the agent's notes still sit on disk.

Both results match how Claude Managed Agents handles memory stores in self-hosted sandboxes. Anthropic hosts each store, and the SDK's `EnvironmentWorker` (Python, TypeScript or Go) downloads a working copy to `/mnt/memory/<store-name>/` for the session. On teardown the worker deletes that copy. A killed worker leaves the files behind.

Since the working copy lives on the site's infrastructure, the leftovers are the site's to remove. The team can let workers reach teardown where possible and add its own cleanup step after a kill. Permissions and isolation between sessions sharing that filesystem are also the team's responsibility, which matters while stale files remain.